"Retired" is the model status under which every Claude API request to that model fails, whatever the request contains. The status belongs to a model on a particular platform. Claude Sonnet 4.5, for example, is retired on Anthropic-operated platforms. Partner-operated platforms decide their own retirement schedules, so Anthropic's dates don't tell a developer when a model retires there. The Model deprecations page gives a model's status, and its Deprecation history lists retirement dates and recommended replacements.